Opening a session on claude.ai/code from VS Code is done through a small element in the footer, visible while Remote Control is on and also when it has failed. Switching the feature on or off is the job of the `/remote-control` command. Claude Code 2.1.251 introduced this footer pill in the VS Code extension as the replacement for the Remote Control banner.